The `quote-build` skill of Anthropic's Claude for Manufacturing plugin tells Claude to "Record what was declined, too" in a quote's change record, the log written for every revision. Its example is a customer who asked for 60-day terms and did not get them. According to the skill, that customer will ask again on the next order, and the estimator should walk in knowing it.